`messages.stream()` does the assembly work for a streamed request in the Claude API Python SDK. It puts together the response text, the tool inputs and the usage, and `get_final_message()` returns the result. Collecting those same values from individual events in application code is a mistake to avoid with this helper. The low-level form differs: `messages.create()` with `stream=True` yields raw events only and accumulates no final message.

```python
with client.messages.stream(
    model="claude-opus-5-6",
    max_tokens=64000,
    messages=[{"role": "user", "content": "Name three rivers"}]
) as stream:
    message = stream.get_final_message()  # already assembled by the SDK
```